**Q: Size and count limits for org plugin marketplaces in Claude?**

Three numbers apply to organization plugin marketplaces on Claude Team and Enterprise plans:

- **ZIP size:** an uploaded plugin ZIP can be up to 200 MB. The limit is enforced both client-side and server-side.
- **Plugin count:** one marketplace holds up to 1000 plugins. The cap is per marketplace and is the same for manual marketplaces, where you upload files, and for marketplaces synced from GitHub or GitLab.
- **Sync time:** each sync operation times out after 30 minutes.

When an upload is rejected because the marketplace is already at 1000 plugins, remove unused plugins to make room.